**I write hooks for our Claude Code setup. Can I attach a note to a tool's result so the auto mode reviewer takes it into account?**

Yes. Use the `classifierContext` field of a PostToolUse hook. It annotates that tool call's result, and the classifier, the model that reviews actions instead of you in auto mode, reads the annotation as application-provided context. The field requires Claude Code v2.1.236 or later, so check your version first.

Don't confuse it with a `PreToolUse` hook that returns `"allow"`. That hook can let an action skip classifier review, whereas `classifierContext` gives the classifier information to read.